Admin is the organization role required to manage test users for a Linked billing app or to publish it. Linked billing, part of the Claude Platform OAuth beta, lets customers link their organizations to your app, and test users are the people allowed to link before the app is live. The role isn't the only requirement: the app itself must already be set up for Linked billing.